Handing Claude a question, a task, or a problem from a Slack channel takes one message, and any member of the channel can send it. The request and the mention belong together in that message, as in asking where launch prep stands while tagging Claude in the same line. A message that asks for something and includes `@Claude` is what starts a working session in Claude Tag.